`BetaManagedAgentsAgentToolset20260401Params` is the C# SDK type for the agent toolset in Claude Managed Agents (beta). Its `DefaultConfig` property sets the default permission policy for the toolset, while `Configs` is a list of settings for individual tools. The finished object goes in the agent's `Tools` list.

```csharp
var toolset = new BetaManagedAgentsAgentToolset20260401Params
{
    DefaultConfig = new() { PermissionPolicy = new BetaManagedAgentsAutoPolicy() },
    Configs = [new BetaManagedAgentsWebFetchToolConfigParams { Enabled = false }],
};
```